**Questions and answers: prices and the console on self-hosted Claude Managed Agents**

**Where does a session's cost come from?** A self-hosted Claude Managed Agents server calculates it for session budgets from two settings. `pricing.models` covers tokens, and `pricing.session_runtime_per_hour` covers running time.

**What does `pricing.models` contain?** It maps each model ID to an `input` price and an `output` price, both in US dollars per million tokens. It can be set only in the settings file. The defaults are Anthropic's list prices as of the release your server runs, and any model that you leave out stays on its default.

**Is runtime charged by default?** No. `pricing.session_runtime_per_hour`, or `CMA_PRICING__SESSION_RUNTIME_PER_HOUR`, is the US dollar price for each hour that a session runs, and it defaults to `"0"`.

**Why can't I put a budget on a session?** Check whether one of its models has no price, which rules out a budget. Price any ID that you added or mapped if it doesn't start with a known model's ID, and quote the numbers:

```yaml
pricing:
  models:
    acme-sonnet:
      input: "3"
      output: "15"
```

**Does the server serve a console?** Yes, unless you turn it off. `console.serve`, with the environment variable `CMA_CONSOLE__SERVE`, decides whether the console on your server is served, and its default is `true`.